# A pairing session on editing a live message thread

Two engineers were working on an agent that uses the SDK helper for message threads, a beta Claude Messages API feature that stores the conversation server-side and continues it by response `id`.

**Ines:** I called `thread.update(...)` and nothing shows up in the request log.

**Tom:** An update never sends a request. It changes the helper's fields, and the change holds for every later turn. C# writes it as `thread.Update(p => p with { ... })`, Java as `thread.update(b -> ...)`, PHP as `$thread->update([...])`. Go assigns a field directly, like `thread.Params.MaxTokens = ...`.

**Ines:** Are other calls silent too?

**Tom:** Two more. `thread.append(...)` adds messages without sending them, and `thread.fork()` copies the thread. Append is `thread.Append(...)` in C# and Go and `$thread->append(...)` in PHP.

**Ines:** Then I'll update `system` now. We're three turns in.

**Tom:** That won't go through. Once the thread has a response, the helper refuses a turn that changes `system` or `tools`. Fixed fields, whose values are stored with the thread, are checked by the API, which rejects a change with `thread_fingerprint_mismatch`.

**Ines:** So how do I get the new prompt in?

**Tom:** Either start a new thread from `thread.params`, or fork and update the fork before its first turn.

**Ines:** Forking sounds shorter.

**Tom:** Check the model first. A fork keeps the thinking blocks. If the model has preserved thinking and you're changing `system` or `tools`, go through the params and leave the thinking blocks out.